**Q: My Claude Managed Agents agent wrote `brief.md` and revised it several times. How can I get the final text out of the session history?**

Replay the session's `agent.tool_use` events for that `file_path` in order. A `write` event sets the content, and an `edit` event replaces one string in it. With the Anthropic Python SDK and the Managed Agents beta:

```python
BETAS = ["managed-agents-2026-04-01"]

content = ""
for ev in client.beta.sessions.events.list(session.id, limit=1000, betas=BETAS):
    if ev.type != "agent.tool_use" or "brief.md" not in str(ev.input.get("file_path", "")):
        continue
    if ev.name == "write":
        content = ev.input["content"]
    elif ev.name == "edit":
        content = content.replace(ev.input["old_string"], ev.input["new_string"], 1)
```

`client` is an `anthropic.Anthropic()` instance and `session` is your session. The `1` limits each edit to a single replacement. When the loop ends, `content` holds the last version of the file.